The `enforcement_status` field of a Claude Platform user profile takes its value from the enforcement actions (Anthropic's restrictions and bans) that are open:

- `banned`: a ban is open.
- `restricted`: at least one action is open, and no ban is among them.
- `unrestricted`: the profile shows no open action.

The last value doesn't rule out refusals. Anthropic can still refuse a request that carries the profile's ID for a reason the enforcement fields don't show.